The development machine of a game-studio engineer runs many containers, and he has been scanning the full Docker listing by eye to spot where his level-testing agent does its work. He runs self-hosted Claude Managed Agents with Docker Compose, whose workers give each session a sandbox container of its own.

Those containers carry a label, so Docker can filter for them:

```bash
docker ps --filter label=cma-server.sandbox
```

The output lists the stack's sandbox containers. To match one to a session, he asks the agent to run `hostname` with the bash tool. The agent reports a name starting with `cma-sandbox-`, and that container appears in the list. Timing affects what he sees, since a sandbox container exits about a minute after a turn ends.